**Review comments on an Agent Skill rollout proposal for Claude Platform**

The proposal under review adds a new Agent Skill, a `SKILL.md` directory of workflow instructions for Claude, to an enterprise workspace. It reads:

> "The Skill is only a small addition, so we will skip evaluation. If one is required, we will check that the output looks right. After launch, we will pull usage numbers from the Skills API."

**Comment 1: evaluation is required.** A Skill can degrade agent performance by triggering incorrectly, conflicting with other Skills or giving poor instructions. Require evaluation ahead of any production deployment.

**Comment 2: output is one gate of five.** Checking for correct, useful results covers output quality, where failures look like formatting errors or missing data in reports. The other four gates are triggering accuracy, isolation behavior, coexistence and instruction following. Good-looking output can hide an instruction-following failure, such as a skipped validation step or the wrong library.

**Comment 3: coexistence needs its own run.** Please test the Skill next to the ones already active. If its description is too broad, it can pull triggers away from them, and a run of the Skill alone cannot show that.

**Comment 4: those usage numbers are unavailable.** Usage analytics are not currently offered through the Skills API. Add application-level logging that records which Skills are included in requests.

**Status:** changes requested.